A developer for a moving company's Claude quote generator assumes that all seven of Anthropic's roles share the same rights on the bucket's encryption key, and writes one line in her notes to cover them. The policies say otherwise.

In customer-owned storage on Amazon S3, part of Enterprise Frontier Safeguards (EFS, in beta), Anthropic's access to the bucket's KMS key depends on the IAM role:

| Role | Rights on the KMS key |
| --- | --- |
| `ingest`, `maintenance`, `transcripts`, `review` | `kms:GenerateDataKey`, `kms:Decrypt` |
| `read` | `kms:Decrypt` |
| `verify` | `kms:GenerateDataKey`, `kms:Decrypt`, `kms:DescribeKey` |
| `media-erasure` | none |

Her notes need four lines, then. `verify` is the only role holding `kms:DescribeKey`, `read` can decrypt but not generate data keys, and `media-erasure` has no use of the key at all.